**Hex-only color options in a pptxgenjs structured deck**

Gridline and shadow colors in `pptxgenjs` will not update if a deck's theme is changed later, because they have to be hex. The pptx skill in `anthropics/skills` lists the affected options: `valGridLine.color`, `catGridLine.color` and `shadow.color`, plus, for a bar chart with one series, `invertedColors` or a `chartColors` with several entries. Their values are read from `THEME`, the object holding the deck's hex palette. No warning appears if a scheme color is passed; the output is simply `<a:srgbClr val="bg2"/>`. Every other color should come from `const C = pres.SchemeColor`, where `C.text1`/`C.text2` mean `dk1`/`dk2` and `C.background1`/`C.background2` mean `lt1`/`lt2`.